# Comparison: Anthropic's employee training and Claude Academy

Anthropic stated on August 20, 2026 that Claude Academy, its AI learning offering, mirrors the company's approach to educating its own employees. The table sets the two next to each other as Anthropic described them.

| | Anthropic employee education | Claude Academy |
|---|---|---|
| Audience | All employees, beginning at onboarding | Learners broadly, with materials designed to be broadly accessible |
| Content | The 4D AI Fluency Framework, best practices on managing what agents know, and how fast the AI exponential moves | Learning about how to use Claude, plus product- and model-agnostic learning on how AI works and how to work with it |
| Help from Claude | Claude-powered tools like Claude Tag, and Claude-moderated Slack channels for IT, legal, and benefits | The installable Claude Academy Skill |

**Audience.** The outside audience is large. Anthropic said millions of people visit Anthropic.com every month to learn how to use AI, and that a dedicated team of educators creates materials on doing so safely, effectively, and with intention.

**Content.** Onboarding includes practice as well as topics. New employees make intentional decisions about what AI should handle and what they should do themselves, and they learn the mistakes AI tends to make in order to review AI-generated work more effectively. Claude Academy's product- and model-agnostic material is not tied to a particular product or model.

**Help from Claude.** Inside the company, tools like Claude Tag supplement live and online instruction by giving instant answers to virtually any question about the company, a person's job, or their onboarding plan. For Claude Academy learners, installing the Skill allows Claude to recommend courses or learning paths based on how the user works.